When stakeholders have accepted an agent's criteria during design (Phase 2) and the evidence has been collected during build and evaluation (Phase 3), deciding whether to launch ought to be "close to mechanical," according to Anthropic's forward deployed engineers. What remains is to document the go/no-go call alongside that evidence and secure approval from the business sponsor plus whichever governance stakeholders are required. In their December 2026 playbook this is step 11, which sits in Phase 4, "Go live."